# Build or adopt agent infrastructure: the StackBlitz decision

StackBlitz, the maker of the vibe coding tool Bolt, had to choose between overhauling its own agent and adopting the Claude Agent SDK, a collection of tools that helps developers build agents on top of Claude Code. Anthropic's case study of Bolt records the considerations.

**What already existed.** Bolt ran on an internal agent that StackBlitz had written, and a major overhaul was being planned. "We were looking at making a ton of improvements to our agent, looking at a v2," said Founding Engineer Dominic Elm. The SDK then arrived, and in his words "it just made a lot of sense to go with something that is already used by so many people."

**Team size.** StackBlitz's AI team is small. Because the SDK is built on the same harness that powers Claude Code, the company could inherit Claude Code's capabilities without matching the investment behind them. The team's focus moved from building and maintaining agent infrastructure to product innovation.

**Flexibility.** StackBlitz was among the earliest teams to go all in on the SDK. After extended experience with it, Elm said: "The way it's currently shaped just allows you to build almost any workflow."

**Support for long runs.** The SDK's hooks made the long runs of Bolt's design system agent feasible. Using the stop hook, the team can keep an agent going through a lengthy workflow, feed feedback back in and alter its trajectory mid-run.

**Cost and uptake.** StackBlitz reported cache efficiency of roughly 90% on the SDK, which lowers inference costs across high-traffic and long-running workflows. More than 10,000 users had uploaded their own design systems to Bolt.